**`Goal cleared after an unrecoverable error`**

`Goal cleared after an unrecoverable error` opens the warning that Claude Code prints when a turn fails on an error that won't clear until you fix it. The active `/goal` completion condition is removed, the warning names the cause, and it closes with `Run /goal again to continue`. Resolve the cause first, then set the goal again:

```text
/goal <condition>
```

Errors of any other kind leave the goal set.